Behind his office's TLS-inspecting proxy, a Linux administrator configured a single proxy variable, `ALL_PROXY`, and relied on Claude Code to sort out certificates for him. After an update, that help stopped.

What he relied on is Claude Code's automatic certificate repair. Version 2.1.319 (November 6, 2026) changed it so that it no longer runs when `ALL_PROXY` is the only proxy variable set.

The fix is to set `HTTPS_PROXY` instead, with the proxy's http:// URL as its value:

```bash
export HTTPS_PROXY=http://proxy.example.com:8080
claude
```

The address above is a placeholder for his own proxy. The scheme in the value is `http://`, even though the variable's name says HTTPS. Machines that already had `HTTPS_PROXY` set don't match the condition, since `ALL_PROXY` isn't their only proxy variable.